An asset manager reviewing a hotel group sees 0.15 in a growth row and has to stop and work out that it means fifteen percent. She would like rates to read as rates throughout the workbook that Claude prepares.

The datapack-builder skill in Anthropic's Investment Banking plugin settles this in Rule 3, which covers percentages, meaning rates and ratios. These values take percentage format with one decimal place. The rule is triggered by the words Margin, Growth, Rate, Percentage, Yield, Return, Utilization and Occupancy.

```
Format:  0.0%
Display: 15.0% NOT 0.15
```

Under the rule, her growth row shows 15.0%. The hotel group's occupancy, margin and yield rows use the same `0.0%` format, since each of those words is on the trigger list.